OpenArt, the Claude-powered AI video agent platform, offers ready-made presets as a starting point for a project. After beginning with a preset, a user can take what works and turn it into variants for new products, formats, audiences and languages. OpenArt's Claude Marketplace listing titles this capability "Start fast, scale fast".